# Part 0 of the Legal Clinic Setup: Who May Run It

Anthropic's `legal-clinic` plugin, kept in the GitHub repository anthropics/claude-for-legal, serves law school clinics, where students supervised by clinical professors provide free legal services. Its one-time setup is a skill called `cold-start-interview`. The interview opens with Part 0, which comes before anything else and settles three matters: who is running the setup, whether the ethical and confidentiality preconditions are met, and which integrations are connected. The answers go into the plugin config under two headings, `## Who's using this` and `## Available integrations`.

The first matter is a role gate. Only the clinic's supervising attorney can run the setup, and that person must be licensed and supervising students under the jurisdiction's student practice rule. When a student, staff member or administrator answers, the skill tells Claude to stop and to have the supervising attorney run `/legal-clinic:cold-start-interview`. Students have a separate command, `/legal-clinic:ramp`, for onboarding each semester.

The skill explains the gate by pointing to the student practice rule, which requires supervision by a licensed attorney, solicitor, barrister or other authorised legal professional in the clinic's jurisdiction. Choices made during setup, such as the supervision model, the gating of consequential actions and the ethics preconditions, are that attorney's call. A confirmed role is recorded under `## Who's using this` with the attorney's name and jurisdiction.

Four preconditions follow the role check: account tier and data-handling terms, client consent and disclosure of AI use, handling of privileged and confidential material, and heightened confidentiality in certain practice areas. The skill requires them to be confirmed with the supervising attorney and the school's IT or ethics office before the professor interview starts and before any student uses the plugin on a real client matter.